**Q: Claude + LangChain RAG agent, Python. Where do I set cloud and region for the Pinecone index?**

Set them in an index specification, then pass that object when you create the index. The Claude Cookbook tutorial "Claude RAG agents with LangChain v1" (March 14, 2024, `pinecone-client` 3.1.0) used `ServerlessSpec` with AWS and `us-west-2`:

```python
from pinecone import Pinecone, ServerlessSpec

pc = Pinecone(api_key="<YOUR_PINECONE_API_KEY>")
spec = ServerlessSpec(cloud="aws", region="us-west-2")

pc.create_index(
    "claude-3-rag",
    dimension=1024,
    metric="dotproduct",
    spec=spec,
)
```

The `cloud` argument names the cloud provider and `region` names where the index is deployed. In this flow the client receives only the API key, and the location travels through `spec=spec`. The dimension of 1024 matches the Voyage AI `voyage-2` embedding model that the tutorial paired with Claude.